Workspace keys are the legacy type of Developer API key on Claude Platform, created by leaving the **Linked account** setting at **Not linked**. Such a key acts as no one, so the departure of the people who set it up does not stop it. Personal keys and service account keys behave differently: each is tied to an identity and does not outlive the person or service account that owns it. Replacing a workspace key provides better security and observability, and new integrations should use a personal or service account key.